**Four checks when a deployed Zoom Team Chat app fails**

When a Zoom Team Chat app runs on a developer's machine but breaks once deployed, four things deserve a look. Confirm with `echo` that `ZOOM_CLIENT_ID`, `ZOOM_CLIENT_SECRET` and `ZOOM_BOT_JID` are set. Make sure the endpoint uses HTTPS rather than HTTP. Resolve port binding trouble by reading `PORT` from the environment, falling back to 4000:

```javascript
const PORT = process.env.PORT || 4000;
```

Finally, check whether the credentials exist but the wrong `.env` file was loaded. The Zoom plugin's Team Chat troubleshooting guide, in anthropics/knowledge-work-plugins, lists these as common causes under "Works locally but not in production".